**Q: I assumed every user who adds our connector gets the Continue with Claude dialog, but some never see it. Does their account matter?**

It does. In the Sign in with Claude beta, Claude skips that connector sign-up dialog box in account-related cases such as these:

* The person already has the connector and has completed sign-in to your product. Removing and re-adding the connector brings the dialog box back.
* The person belongs to a Claude Enterprise organization.
* The person is adding the connector for their whole Team organization. Members see the dialog box when they first connect.
* An admin manages how members sign in to your connector.

Your connector's test page on claude.ai is an exception: it can show the dialog box to Enterprise accounts too.